**Q: Does Anthropic's legal repo have anything for checking the IP terms in a contract?**

Yes. The GitHub repository anthropics/claude-for-legal includes the ip-legal plugin, also called the IP Counsel plugin, and one of its skills is `ip-clause-review`. That skill reviews the IP clauses in an agreement: assignment, ownership, license grants, warranties and indemnities. It is meant for IP terms in employment, consulting, SOW (statement of work), vendor or licensing agreements. It also applies when someone asks to check the assignment language or the license scope, or when an agreement containing IP provisions is pasted or attached.